Marcus, a real estate agent, fires off questions to Claude through Siri between showings and starts chats from buttons on his iPhone's Home Screen. He has assumed that these quick requests are separate from his regular Claude usage, because he never taps the app icon.

They are not separate. In Claude for iOS, the Siri route is the "Ask Claude" intent, which also works from Spotlight search, the Share menu and apps that support iOS intents. Messages sent to Claude through this intent count toward the user's overall usage limit. The Home Screen buttons belong to the Claude widget, which offers chat, dictation and camera access, and interactions started through the widget count toward the usage limit too.

Marcus should include both when judging how much he uses Claude. The intent and the widget are available on iOS 18 and above.